To stop a policy owner from receiving Slack notices about a regulatory gap in the claude-for-legal regulatory-legal plugin from Anthropic, the `owner_slack` value on that gap's tracker entry is left empty. The field normally appears in the tracker like this:

```yaml
owner_slack: "[Slack user ID or handle, if known]"
```

An opt-out is needed because owner notifications start out on. Both the default and the opt-out method are set by the plugin's gap-surfacer skill.